Concurrency looks different from one language to the next, and official Claude API clients reflect that. `CompletableFuture` async, together with builders, belongs to the Anthropic Java SDK. Cancellation through a context, plus functional options, marks the Anthropic Go SDK. An async client whose requests and errors are typed describes the Anthropic Rust SDK, currently in beta. Having both sync and async clients, with Pydantic models, is the design of the Anthropic Python SDK.